To have a refused request taken over by another model on the server side, a developer puts the instruction in the Claude API request. More than one attempt can then be involved, and each attempt's settings resolve according to defined rules. The request field that carries this instruction is named `fallbacks`. Its rules, including how per-attempt settings resolve, are part of the Claude Platform reference on server-side fallback requests.